A vending-machine operator's restock planner shows "out of budget". The owner raises the limit, the app spins while waiting for work to restart, and nothing restarts. No error appears either.

A budget update in Claude Managed Agents (beta) restarts only what paused at the budget. If the session reports `budget_reached` and nothing paused there is still waiting, the update starts nothing. "Waiting" covers a dynamic workflow run (the agent's multi-thread job), a thread, or an unread notice that a run ended. A notice held by the client's own interrupt doesn't count.

In that case the session sends a new `session.status_idle` without `budget_reached`. The planner should accept this event as a valid outcome of the update, clear the budget warning and stop the spinner. If the agent should take a turn, for example on a held notice, the app sends a `user.message`.